**Q: A colleague told me Claude now writes most of Anthropic's code. That sounded exaggerated to me. Is it actually true?**

Your colleague is right, by Anthropic's own account. In his July 21, 2026 article on securing Anthropic's software development lifecycle, Deputy CISO Jason Clinton wrote that Claude authored about 80% of the code merged into Anthropic's codebase at that time. He also reported that more than half of all code was being merged by Anthropic's internal version of Claude Tag. People remained part of the process: human engineers focused on directing the work, setting intent and owning final approval. Clinton described the change as Claude evolving "from coding assistant to primary creator and reviewer."